Managed Agents on Claude Platform does not offer cache diagnostics. That feature, which compares two consecutive requests and names the part of the prompt that changed (the model, the system prompt, the tools or the message history), belongs to the Messages API alone. Its `diagnostics` object is accepted on `/v1/messages`, on the Claude API and on Claude Models on Google Cloud (Anthropic managed), and it cannot be used with Managed Agents.